**Delegating and consulting in one session**

A research coordinator may need to hand tasks to specialist agents and also get a more capable model's judgment on a hard decision. Claude Managed Agents, under the `managed-agents-2026-04-01` beta header, supports both in a single session without forcing a choice. Specialists and the advisor are listed side by side in one roster: specialist entries identify agents, while `{"type": "advisor", "model": ...}` names the model to consult. That shared list is the `agents` array inside the agent's `multiagent` block.